Enterprise Frontier Safeguards (EFS), in beta on Claude models on Google Cloud (Google managed), has account prerequisites for platforms that offer it to their own end customers. On the Anthropic side, you need an organization on the Claude Console that was created as a company and not through Google Cloud Marketplace, and you need the Organization Admin role in it. On the Google side, you need the Owner role on a Google Cloud project that carries no production traffic and is used only for end customers with EFS.